**Incident write-up (illustrative): an API key labeler that stopped finding the Default Workspace**

*Background.* A Python job lists API keys through Anthropic's Admin API and labels each parsed key object by where it is scoped. It was written for API version `2023-06-01`:

```python
label = "default" if key.get("workspace_id") is None else "other"
```

*What happened.* After the job switched to `2026-10-21`, every key was labeled `default`. That version removes `workspace_id` from API key responses, so the lookup always came back empty.

*What we learned about the old logic.* It had been imprecise all along. In `2023-06-01`, `workspace_id` is `null` for two kinds of key: one scoped to the default workspace and one scoped to the organization. The job had merged them.

*Fix.* Version `2026-10-21` provides `scope`, which separates the cases. A key scoped to any workspace, the default one included, carries that workspace's real ID in `scope.workspace_id`. A key scoped to the organization has `{"type": "organization"}` and no `workspace_id`. To recognize the Default Workspace, the job now calls List Workspaces with `include_default=true`, takes the workspace named `"Default"`, and passes in its ID:

```python
def label(key, default_workspace_id):
    scope = key["scope"]
    if scope == {"type": "organization"}:
        return "organization"
    if scope["workspace_id"] == default_workspace_id:
        return "default"
    return "other"
```

*A change we reverted.* One engineer also renamed the `workspace_id` filter on the API key list request. That filter keeps its name in `2026-10-21`; only the response field was replaced. The same is true of the `group_type` query parameter on the rate-limit list endpoints, which is unchanged.